A museum guide chatbot's developer runs `prefix_diff.py`, the preserved-thinking migration script that compares pairs of requests, over chats in which each Claude model has its own system prompt. The script flags several handoffs that the Claude API accepted without complaint.

The script has limited knowledge of model pairs. It passes a round trip through a model that doesn't run the prefix check (the test that the conversation before a `thinking` block is unchanged), identified by its Claude API ID, when the return undoes a change to `system` or `tools`.

Otherwise it doesn't know which models read each other's blocks. It flags the first switch, and it flags a return that replays new blocks from the other model, even where the API accepts them. Treat these findings as unconfirmed, and check them with the workflow's probe before changing the chatbot's code.